Priya is building a desktop assistant that connects to whichever tool servers her users add. She keeps a hand-edited spreadsheet of what each server offers and which protocol revision it speaks, and the spreadsheet falls out of date whenever a server changes.

The Model Context Protocol (MCP) specification version 2026-07-28 lets her ask the server directly. The `server/discover` method is a request that the client sends, asking the server to advertise three things: the protocol versions it supports, its capabilities, and other metadata. Her assistant sends a JSON-RPC request with `method: "server/discover"` and reads the answer from the returned `DiscoverResult`, where `supportedVersions` lists the versions and `capabilities` describes what the server can do. Every server on this protocol version must implement the method, although calling it is optional for clients.